**Q: What can I actually do with engagement notes through the Zoom Contact Center API? I'm trying to work out how far I can automate them.**

The Notes tag has four operations: three for reading and one for updating. You can list notes without naming an engagement (`notes`), list the notes of one engagement (`engagementNotes`), get a single note (`getNote`) and update a single note (`noteUpdate`).

```
GET   /contact_center/engagements/notes
GET   /contact_center/engagements/{engagementId}/notes
GET   /contact_center/engagements/{engagementId}/notes/{noteId}
PATCH /contact_center/engagements/{engagementId}/notes/{noteId}
```

The endpoint inventory in the Zoom plugin for Claude lists no create or delete operation under the Notes tag. Getting or updating one note requires both the engagement ID and the note ID in the path.